**I'm fairly new to running the Claude apps gateway. When someone opens Claude Desktop and it asks the gateway for its configuration, is that logged anywhere I can search?**

Yes, in the gateway's audit log. Claude Desktop requests its configuration from the `/user/bootstrap` endpoint, and each of those requests is recorded under one of two names: `desktop_bootstrap.serve` or `desktop_bootstrap.denied`. Search the audit log for those strings to see Claude Desktop's bootstrap traffic. If a user isn't getting a configuration, remember that the endpoint is opt-in: it returns 404 unless the policy matching that user has a `desktop` key, and an empty `desktop: {}` is enough. It also requires Claude Code v2.1.203 or later on the gateway server.